**Redirecting Write calls to another path (TypeScript)**

To send an agent's Write calls under a `/sandbox` prefix, a `PreToolUse` callback in the TypeScript Claude Agent SDK copies the tool input, changes `file_path`, and approves the result with `permissionDecision: "allow"`. Other tools and events get `{}`. The changed input travels in `hookSpecificOutput`, beside `hookEventName`, as `updatedInput`.

```typescript
const redirectToSandbox: HookCallback = async (input, toolUseID, { signal }) => {
  if (input.hook_event_name !== "PreToolUse") return {};

  const preInput = input as PreToolUseHookInput;
  const toolInput = preInput.tool_input as Record<string, unknown>;
  if (preInput.tool_name === "Write") {
    const originalPath = toolInput.file_path as string;
    return {
      hookSpecificOutput: {
        hookEventName: preInput.hook_event_name,
        permissionDecision: "allow",
        updatedInput: {
          ...toolInput,
          file_path: `/sandbox${originalPath}`
        }
      }
    };
  }
  return {};
};
```